**`HTTPS_PROXY` and `HTTP_PROXY` for Claude Code**

`HTTPS_PROXY` and `HTTP_PROXY` are the environment variables that configure a corporate proxy for Claude Code. With a corporate proxy in place, Claude Code's traffic is routed through an HTTP/HTTPS proxy. This setup fits an organization whose rules say that all outbound traffic must go through a proxy server, whether the reason is security monitoring, compliance, or network policy enforcement. It is a different configuration from an LLM gateway.